Solve Intelligence's model evaluation put Claude through real patent tasks with known answers, as Anthropic's case study of the patent AI company recounts. Claude had to find one claim limitation buried in hundreds of pages of earlier patents. It also had to build a response to a 103 rejection, which is the patent examiner's objection that an invention is obvious.